Diego is building a running log as an MCP App, which is interactive UI that his MCP server renders inside a Claude conversation. Testers have two complaints. After reviewing their mileage, they have to retype the details in the chat box to ask for a training schedule. They also take screenshots of the log because they have no way to keep a copy.

Two MCP App capabilities in Claude cover these complaints. Messages let the app send Claude a message, so Diego can add a button that asks Claude for a plan when someone clicks it. Downloads let the app save a file to the user's device, so a second button can hand the runner a file of the log in place of a screenshot.